**Q: I triggered a manual run of my Managed Agents deployment to test the webhook handler, and no run events came through. Did I misconfigure the subscription?**

The subscription may be fine. Claude Managed Agents emits `deployment_run.started`, `deployment_run.succeeded` and `deployment_run.failed` for scheduled runs only. Manual runs emit no `deployment_run.*` events at all, so a manual trigger can't exercise that part of your handler. Test it against a run that the schedule starts.

When scheduled events do arrive, pair them by `data.deployment_run_id`. The `.succeeded` or `.failed` event for a run carries the same `data.deployment_run_id` as that run's `.started` event. Key your records on this ID instead of on arrival order, because webhook events are not delivered in the order they occurred.